Workflows are the generally recommended starting point when building with the Claude API: implement them wherever possible, and resort to agents only when they are truly required. A workflow is a predefined series of calls to Claude, while an agent lets Claude plan its own use of basic tools. The reasoning is that an engineer's primary goal is to solve problems reliably, and users probably care less about a fancy agent than about a product that works consistently.